On a freshly issued laptop, Lucas installs the gcloud CLI, signs it in with `gcloud auth login` and points Claude Code at his team's Google Cloud project. His first message fails with "Could not load the default credentials". He is puzzled, because gcloud itself works.

The gcloud CLI's own login is a separate sign-in from the one that Claude Code needs. On Google Cloud's Agent Platform, the home of Claude Models on Google Cloud (Google managed), Claude Code calls Claude with Application Default Credentials, and the error means they need to be set up. The fix is one command:

```bash
gcloud auth application-default login
```

Each person runs it for their own account. Lucas then sends Claude Code another message, and an answer tells him that it is reaching Claude through Google Cloud.